**Design note: what `null` means in Claude Compliance API preference data**

Our importer reads `GET /v1/compliance/organizations/{org_uuid}/user_preferences`, a beta endpoint for Enterprise organizations, and stores two nullable strings per member. `conversation_preferences` is the "Instructions for Claude" text from the member's personal settings. `cowork_global_instructions` is the "Global instructions" text for Cowork, Claude's desktop agent. The API has already trimmed whitespace from both ends of each string.

**Decision.** We label a `null` as "no value returned", not as "the member has no instructions".

**Reasoning.** A `null` has three possible causes: the text was never set, it was cleared, or the API is withholding it. Withholding always covers both fields, and the member is handled as though they had set neither. It applies in two cases.

The first is a domain claim. When a member's personal account was subject to one and the member opted to start fresh, or gave no response before the deadline, both values are withheld, including anything they saved afterward.

The second is an account move. A member who started transferring their account's data into an organization earlier than September 1, 2026 (UTC) has both values withheld, even when the transfer never finished.

**Consequence for queries.** The default listing contains only members with at least one value set, so a member treated as having set neither is absent from it. The importer passes `include_unset=true` (the default is false), which returns every current member and puts `null` wherever no value counts as set.